**Q: Claude's voice chat keeps getting confused at my coworking space because other people are talking. Any fix?**

Switch from hands-free mode to push-to-talk. Claude's voice mode offers both: hands-free, the default, listens continuously, while push-to-talk has you hold down a button as you speak and let go when you are finished.

Because you decide exactly when Claude is listening, push-to-talk is more reliable in loud places such as a busy street, a crowded room, or a desk near other conversations. It is also the right choice whenever Claude struggles to separate your voice from the sounds around you.